# Intake Questions for a Zoom Phone Problem

The Zoom plugin is a partner-built Claude plugin for planning, building and debugging Zoom integrations, kept in the anthropics/knowledge-work-plugins repository on GitHub. Its phone skill contains a reference called "Forum-Derived Top Questions (Phone)", a checklist of the most common recent Developer Forum questions about Zoom Phone integrations. The checklist opens with five routing questions to ask first.

**Integration surface.** The first question is which part of Zoom Phone the integration uses. The options are Smart Embed, the Phone REST API, webhooks, and URI launch through `zoomphonecall://` or `zoomphonesms://`.

**App and auth type.** An app may use Server-to-Server OAuth or user OAuth. The reference asks which one is in use and also who the token is acting as.

**Account posture.** This term groups four checks: whether a Zoom Phone license is assigned, whether the user is enabled, which admin permissions apply, and what the site or queue scope is.

**Exact failure.** A complete description of the failure combines the HTTP status, the Zoom `code` and `message`, the name of the endpoint or event, and a sample payload.

**Correlation IDs.** The last question is which identifiers are available for the call. Four are named: `call_id`, `call_history_uuid`, `call_element_id` and the recording ID.

After these questions, the checklist turns to specific problem areas, among them Smart Embed failures, recording download errors, webhooks and pagination. Most of these entries list the common asks and then an answer pattern.